**The `anthropic-version` header for Claude 4.6 and earlier on Bedrock (Rust)**

The `anthropic-version` header has to be set on the call when the Claude API Rust SDK is used with Claude 4.6 or earlier on Amazon Bedrock. No older Rust release exists to pin for these models, so the header is the way to handle them. Its value is `bedrock-2023-05-31`, or `2023-06-01` with the `bedrock_mantle` module. Add one of these to the call:

```rust
.header("anthropic-version", "bedrock-2023-05-31")
```

```rust
.header("anthropic-version", "2023-06-01") // with bedrock_mantle
```